Telling a work item apart from the session behind it is simple inside an `--on-work` script, because each has its own environment variable. That script is what the `ant` CLI command `ant beta:worker poll` calls for every claimed item in self-hosted Claude Managed Agents (beta), and the poller fills in both variables for it. Look for the item in `ANTHROPIC_WORK_ID` and for the session that it represents in `ANTHROPIC_SESSION_ID`.